A meeting-notes service uses a 20-second limit for all its Claude calls. That suits short standups, but an all-day workshop transcript never yields a summary: the client appears to give up, start over and give up again.

That cycle is how the Anthropic Python SDK treats a non-streaming request whose latency exceeds the configured `timeout`. The client ends the connection and retries without having received a response. Timeouts are retried twice by default, and a request that is expected to outlast the limit meets the same limit on each attempt.

The fix is to stream the long request with `stream=True`, or to give it more time:

```python
from anthropic import Anthropic

client = Anthropic(timeout=20.0)
transcript = "..."

client.with_options(timeout=300.0).messages.create(
    max_tokens=1024,
    messages=[{"role": "user", "content": f"Summarize: {transcript}"}],
    model="claude-opus-5-6",
)
```

Other requests on `client` keep the 20-second limit.